**Letting users pick a camera or microphone in a custom Zoom video app**

Device selection in a Zoom Video SDK web app has two parts: finding out what hardware is available, and changing the one in use. The lists of cameras, microphones and speakers come from the `ZoomVideo` object, whereas the change is made on the stream returned by `client.getMediaStream()` using a device ID.

```javascript
const cameras = await ZoomVideo.getCameras();
const mics = await ZoomVideo.getMicrophones();
const speakers = await ZoomVideo.getSpeakers();

const stream = client.getMediaStream();
await stream.switchCamera(deviceId);
```

For audio input, the matching call is `stream.switchMicrophone(deviceId)`. These methods appear under custom controls in the custom video guide of the partner-built Zoom plugin for Claude.